Olu supports several developers' laptops and wants a troubleshooting routine in Claude Code to begin with a snapshot of the environment. The snapshot needs more than one line of shell, and squeezing it into a single pair of backticks is hard to read.

Claude Code skills have a block form of dynamic context injection for this case. Dynamic context injection runs shell commands before a skill's content is sent to Claude and replaces them with their output. The inline `` !`<command>` `` form suits one command. For multi-line commands, Olu opens a fenced code block with ` ```! ` in his `SKILL.md`:

````markdown
## Environment
```!
node --version
git status --short
```
````

When the skill is invoked, those commands run first, and Claude receives the Node version and the short git status under the heading rather than the commands.